The Compliance API follows a pull model: your Claude Enterprise organization sends the requests, and Anthropic's API returns the data. Those calls come after the fact, once the activity being retrieved has already taken place, and they serve audit and export. The direction is the reverse of Inference hooks, the feature in which Anthropic calls a server that your organization or its security vendor operates before inference runs.